**Am I right that the Superhuman Docs plugin for Claude treats documents and pages as separate things, each with its own tools?**

That matches the tool list on the plugin's Claude marketplace listing. Three tools carry the document prefix: `document_create`, `document_delete` and `document_outline`. Four others carry the page prefix: `page_create`, `page_update`, `page_delete` and `page_describe`. Both sets include a create tool and a delete tool. They differ in the rest: documents have an outline tool, whereas pages have an update tool and a describe tool. No tool named for updating a whole document appears in the list. Together these seven make up part of the 24 tools the Superhuman Docs plugin lists.